Step 0 of the tax-season-organizer skill in Anthropic's Small Business plugin is a country check. Before picking a mode, Claude is told to read the `Country` value from the `## Business context` block, and to ask the user when that value is absent. The check exists because both of the skill's paths, the quarterly estimate and 1099 prep, deal only with US federal tax: self-employment tax, the federal bracket table, 1099-NEC and W-9.